The Linked platforms page in the Claude Console offers two kinds of monthly limit for apps connected through linked billing (beta). Console calls such a limit a spend cap. One kind is set for a single app on that app's own page. The other is a default limit, which applies to each app separately and isn't a cap shared across apps. A limit set on an app's page replaces the default. The organization's own monthly limit, found under Spend limits, still applies, and requests are refused when either limit is reached.